Some jobs on an iPhone take more than one request to Claude, or need Claude's reply handed on to another app or action. For these more complex workflows, iOS 18 and above lets a user chain several Claude steps, mix them with actions from other apps, automate the sequence, and process the responses. The tool is the iOS Shortcuts app, and the piece that calls Claude is the "Ask Claude" action from Claude for iOS. Its messages are counted against the user's overall usage limit.